**Several teams share our Compliance API quota. How can my job see how much is left without counting everyone's calls?**

Read the response headers. Once your API key authenticates, Compliance API responses report the shared budget:

```http
anthropic-ratelimit-requests-limit: 600
anthropic-ratelimit-requests-remaining: 0
anthropic-ratelimit-requests-reset: 2026-04-21T14:38:25Z
```

The first is the per-minute request budget, the second is what is left in the current window, and the third is the RFC 3339 timestamp when the window resets and the full budget is restored. Use them to throttle proactively instead of waiting for a 429.

Two exceptions apply: responses from the Security posture endpoint, and from the remote session list with `order_by=updated_at`, can report their own limit instead.